With both a login and an Enterprise Admin Console sign-in in play, the time that an app sees is the earlier of the two end times. Version 0.3.347 of the Claude Agent SDK for TypeScript brought the Enterprise Admin Console sign-in into this calculation. The value is reported on result messages as `credential_expires_at`.